A property manager scheduled a weekly rent summary in Cowork, and the real estate company's developer tries to chart the runs by date. Filtering to last week shows nothing, even though the summary arrived.

In the Compliance API, each cloud run of a Cowork scheduled task takes place in a remote session with the same owner as the task. Because a user created this task in Cowork, its sessions are user-owned: `user` identifies her, `agent_id` and `started_by_user` are `null`, and a `user_ids[]` filter naming her on `GET /v1/compliance/apps/sessions/remote` matches them.

A run can start a new session or continue an existing one. In the second case, `created_at` records when the session began, not when the run took place, so a narrow `created_at` window can miss it. Counting sessions therefore does not count runs. Access requires Claude Enterprise and a Compliance Access Key with the `read:compliance_user_data` scope.